**Changing what a recurring Claude task does or how often it runs**

Turning a daily briefing into a weekly one, rewriting its prompt, or switching it from Auto to Manual does not require creating a new task. An existing scheduled task can be opened and its cadence, instructions, or approval mode edited. For the approval mode, use the web or Claude Desktop; the option exists only when your account offers modes to pick from. All of these edits start on Claude's **Scheduled** page, which paid-plan users reach from the left sidebar or under **Explore**.